From a laptop, the greenhouse monitoring tool responds instantly, so the developer at a flower grower concludes that the network is fine. Claude still can't reach it.

The laptop is the wrong vantage point. Claude's requests to this Model Context Protocol (MCP) server pass through an MCP tunnel in Claude Enterprise, and the tunnel's proxy makes the connection to the server. When the proxy logs `upstream connection failed` or `DNS lookup failed`, test from the proxy's own pod or container. Check the route's host and port, then DNS, then any firewall or network policy.

Helm installs have one more check. With the chart's egress policy on, the server must appear in the top-level value `networkPolicy.egress.mcpServers`. If that list is empty, add your other servers too, because the first entry ends the default rule allowing all pods in the release's namespace.